A snow-clearing dispatch service has a municipal client with two groups of agents, one for route planning and one for experiments. The dispatcher's developer guesses the group from the hour at which each request arrives, which fails during night storms.

The origin is written into each workload authorization grant, the short-lived JWT that Anthropic sends for agents in Claude Managed Agents. The feature is in beta and available by request. Anthropic sets two claims about where the grant comes from:

```json
{
  "workspace": "wrkspc_01JwQvzr7rXLA5AGx3HKfFUJ",
  "platform": "managed_agents"
}
```

`workspace` is the ID of the workspace that the session runs in, and `platform` has the value `managed_agents`. If the client runs each group in its own workspace, the authorization server can narrow access by `workspace`. Checking only the issuer would admit every agent in the client's organization.